Picking among several Anthropic organizations in the Verification Portal comes down to the purpose of the cloud account link. Is it for a program? Then use whichever organization holds the program or has an application for it underway. Is it for sending user profile IDs? Then use the one where your user profiles are created. If one organization fits the first purpose and another fits the second, the decision goes to your Anthropic account team.